**Giving Claude tasks in voice mode**

Voice mode, the Claude apps' spoken-conversation feature, accepts tasks as well as questions. A user can ask Claude to do something like make a presentation and then keep talking while Claude works on it. This part of voice mode is limited to the Pro, Max, Ultra, and Team plans. Free and Enterprise plans include voice mode itself but not tasks, and tasks aren't available in Claude for Apple Watch.